**Enable using Option+Enter for multi-line prompts**

**Enable using Option+Enter for multi-line prompts** is a general setting of the Claude Code JetBrains plugin, under **Settings → Tools → Claude Code [Beta]**. It concerns using Option+Enter for prompts that span several lines, applies to macOS only, and requires a terminal restart. Should the Option key be captured unexpectedly, turn this setting off and also clear the **Use Option as Meta key** checkbox in **Settings > Tools > Terminal**.